A patent attorney at a small firm spends much of her week moving between patent records, office files and court decisions. She already uses Claude for other work and wonders whether it can reach that material directly.

DeepIP offers a connector for this purpose. DeepIP describes itself as an AI patent intelligence platform, and its connector is listed in the Claude marketplace on claude.com under the tagline "Patent search, file history, and litigation tools." According to the listing, the connector gives Claude search and retrieval over patent and IP-legal (intellectual property law) sources, including patents, prosecution file histories, cited prior art and case law.

To use it, she adds the DeepIP MCP (Model Context Protocol) URL for her region as a custom connector in Claude and signs in with a DeepIP account. Every tool on the connector is read-only retrieval.